**Support thread: "`ant beta:agents list` disregards my filter"**

**Question.** I am using the Anthropic CLI (`ant`) to look at our agents, a beta resource of the Claude API. I want the IDs of ten agents, but this opens an interactive viewer with everything in it:

```sh
ant beta:agents list --transform id -r --limit 10
```

**Reply 1.** That viewer is `explore`, the CLI's interactive TUI. It is what list and retrieve commands launch at a terminal when `--format` is missing (`stream` commands launched it as well before `ant` 2.17.0). On lists and streams, `explore` pays no attention to `--transform`, `-r` or `--max-items`. For a list, add `--format json` and those flags take effect.

**Follow-up.** The filter works now, but I get far more than ten IDs.

**Reply 2.** `--limit 10` asked the server for pages of ten, and `ant` kept paginating automatically. The flag that stops after a total count is `--max-items`:

```sh
ant beta:agents list --transform id -r --max-items 10 --format json
```

**Follow-up.** Ten IDs, thanks. One more thing: why does the plain path `id` work? I expected to write a path that first reaches into the page holding the agents.

**Reply 3.** `--transform` takes a GJSON path, a query expression for JSON, and on a list endpoint `ant` evaluates it separately against each item. Every agent is handed to the path in turn, so `id` refers to a field of one agent. If you do need the path to see the whole page rather than its items, pair `--transform` with `--format raw`.